**`judge_model` and `judge_usage` in eval results**

`judge_model` and `judge_usage` are fields that an eval of a Claude application records to keep the cost of its LLM judge (a model that scores outputs) apart from the cost of the system under test. With that separation, judging expense neither hides nor dampens the differences between variants. The tested system's own cost is derived from the tokens recorded for each row and the model that actually served that row, including its cache rates. A flat assumed rate is never used.